**The `inference_geo` field and its two levels**

`inference_geo` pins the geo, meaning the location, in which model inference runs for a Claude Managed Agents agent. It was added on August 7, 2026, and works at two levels. At the agent level, it is set inside the `model` object when the agent is created. At the session level, a single session can override the value that the agent carries.